Agents were deployed for production code at 86% of organizations, and AI assistance with development was in use at nearly 90% of them. Those two numbers supported Anthropic's statement, on December 9, 2025, that "Coding leads adoption." They were gathered in the survey that Anthropic and the research firm Material conducted for the 2026 State of AI Agents Report.